**Notebook 01: Chief of Staff**

Notebook 01, Chief of Staff, is the middle entry in the Claude Cookbook's agent SDK tutorial series for the Python package `claude_agent_sdk` (three notebooks as of September 12, 2025). Its advanced features are memory, output styles and planning mode. It also teaches multi-agent coordination through subagents, governance through hooks and custom commands, and enterprise-ready agent architectures. The full implementation of this multi-agent framework is in the `chief_of_staff_agent/` directory.